**`UserProfiles.ActionUrls` on `AnthropicAwsClient`**

`UserProfiles.ActionUrls` requests are not supported by the AWS gateway. Version 0.7.0 of Anthropic.Aws, the AWS package of the Anthropic C# SDK, was released on 2026-10-20 and changed `AnthropicAwsClient` to throw an exception for these requests. The exception type is:

```csharp
NotSupportedException
```

The change applied specifically to `UserProfiles.ActionUrls` requests made on `AnthropicAwsClient`, the client class in that package.